The type `BetaContainerSkill` describes a Skill reference inside the `container` of a beta Messages request, in Claude SDK releases that dropped the `skills-2025-10-02` header, such as TypeScript 0.122.0 and Go 1.68.0. It is the renamed form of what earlier releases called `BetaSkill`. The fields `type`, `skill_id`, and `version` stay as they were:

```json
{"type": "anthropic", "skill_id": "xlsx", "version": "latest"}
```

The name `BetaSkill` now refers to the Skill resource, which mirrors how the non-beta types separate `Skill` from `ContainerSkill`.